Ruby LSP is a plugin listed in the Claude marketplace, described there as a "Ruby language server for code intelligence and analysis." It integrates the Ruby Language Server into Claude Code, so that Claude Code has code intelligence and analysis available for Ruby projects. The plugin is built on Shopify's open-source Ruby LSP implementation. Its listing names features such as go-to-definition, hover documentation, code completion, signature help and diagnostics.